If a connection drops right after the agent pauses on a tool call, the request for a decision may be among the past events by the time the client returns. A Java client reconnecting to a Claude Managed Agents session (beta) therefore looks for paused calls in the listed history as well as on the live stream. It answers them the way the normal streaming loop does, by sending `BetaManagedAgentsUserToolConfirmationEventParams` with `ALLOW` or `DENY`. The past events that need this are calls whose evaluated permission is `ask` and that show neither a confirmation nor a result.